The Claude Security plugin's patch review brief, the file `patch-review-brief.md` in the anthropics/claude-plugins-official repository, includes a rule on how the reviewer of a proposed fix refers to credentials. It reads: "Name a credential by its file and line, never by its value." The instruction closes the brief's description of what the reviewer reports, which is a set of numbered attack-path lines followed by a `PATHS:` count.